A table or chart built from current figures needs two steps: someone has to find the numbers, and something has to calculate with them. Take a comparison of the top five cloud providers' earnings for this quarter. Claude can look up the data, write Python to process it and lay it out, and optionally go back for another search when the first round left something uncovered. On Claude Platform this is achieved by giving Claude the web search tool together with the code execution tool.